Anika's team reaches Claude models through a third-party provider, and she wants AI-driven vulnerability scanning wired directly into the workflow her developers already use. A colleague pointed her to the hosted scanner, which runs on Anthropic's agent infrastructure, and she asked whether another route exists.

The Claude Security plugin for Claude Code fits her setup. It is a separate feature from hosted Claude Security (in beta for Enterprise plans), built on the same technology. The plugin is meant for three groups: users who want to integrate the scanner directly into their workflows without relying on Anthropic's hosted agent infrastructure, users with Zero Data Retention (ZDR) requirements, and users who need model access through a third-party provider.

Anika matches the first and third descriptions. The plugin uses whichever models are available in her Claude Code account, so these may differ from the hosted service's model.